**We placed our own `claude` wrapper script first on `PATH` to apply network controls. That covers every Claude Code process, doesn't it?**

It misses background agents. These run under Claude Code's background supervisor process, and the supervisor and its workers launch Claude Code from a fixed path. They never look up `claude` on `PATH`, so a wrapper placed earlier there is bypassed by every background agent.

Whatever your corporate launcher does, whether sandboxing, network controls, or credential injection, won't be applied to those sessions through the `PATH` trick. The supported way to reach them is the `processWrapper` setting, which puts your launcher in front of the supervisor, its workers, and certain other background processes.